**`environment_variable` credentials and the egress gateway**

Some `environment_variable` credentials could be read by sandbox code in self-hosted Claude Managed Agents deployments that use the egress gateway. The affected ones have a value that contains `%25` or ends in `%2`. Find them and replace them, but wait until every egress gateway has been upgraded, so that the replacement values aren't exposed as well.